**Q: Why does the trading comps table in S&P Global's banking tear sheet include growth and margin rows? I expected just valuation multiples.**

A: The Investment Banking / M&A reference for the tear-sheet skill, part of S&P Global's partner-built plugin in the GitHub repository anthropics/financial-services, puts multiples and operating metrics in one table on purpose. Its reasoning is that bankers use the two together and do not read multiples in isolation. The Trading Comps table has four rows: EV/Revenue (NTM), EV/EBITDA (NTM), Revenue Growth % and EBITDA Margin %. EV is enterprise value, and NTM (next twelve months) marks a forward multiple. Across the top, the subject company gets a column, each comp (comparable company) gets its own column, and the last column is Peer Median.